**Where can I use the fallbacks parameter?**

*Refusal fallbacks work well in our direct Claude API calls. We also run batch jobs and have a deployment on Amazon Bedrock. Can I add the same parameter there?*

Neither supports it. `fallbacks` is the beta Messages API parameter that re-runs a request on another model after a policy decline, for instance from Claude Fable 5.2 to Opus 4.8. Its availability elsewhere is as follows:

- The Batches API rejects the parameter.
- It is unavailable on Amazon Bedrock, Vertex AI and Microsoft Foundry.
- The documentation does not list it for Claude Platform on AWS.

If shared code builds your request bodies, have it include `fallbacks` for direct calls to `https://api.anthropic.com/v1/messages` and leave it out of batch requests and Bedrock traffic.